Players of a text adventure often leave for hours and then resume. On those resumed turns the game's logs show `previous_message_not_found`, and the developer has been searching for a prompt change that may not exist.

The value is a `cache_miss_reason` type from cache diagnostics on the Claude API. The feature compares a new request against a stored fingerprint (hashes and token-count estimates) of the earlier one. This type means no fingerprint exists for the supplied `previous_message_id`, so nothing was compared. It is not evidence that the request changed.

Three causes are typical: the earlier request omitted the `diagnostics` object, it ran in a different workspace, or too much time has passed since it was sent. Long pauses fit the last one. To get a usable comparison, the developer includes `diagnostics` on every turn and tests with consecutive turns sent close together in time.